**Q: My understanding is that the string-to-object change in Anthropic Terraform provider 0.2.0 also hit read-only attributes, where only my expressions need edits. Have I got that right?**

A: Yes. Three read-only resource attributes became objects in version 0.2.0, so only expressions that read them change: `paused_reason.error.error` on `anthropic_beta_deployment`, `state.disabled.reason` on `anthropic_beta_telemetry_destination`, and `attachment` on `anthropic_external_key`.

Data sources changed too. They carry the same changed attributes where they have them, and further ones include `source` on `anthropic_rbac_role`, `anthropic_rbac_roles`, `anthropic_beta_rbac_role` and `anthropic_beta_rbac_roles`, and `limits.source` on `anthropic_workspace_rate_limits`. An unedited comparison with a string raises no error from `validate` or `plan`.